A data scientist at a gaming studio is running a live experiment while also covering the help channel, and she cannot watch both closely.

Anthropic's data team handles these two jobs with Claude Tag loops, which are tasks Claude runs in Slack on a schedule or in response to unusual changes. The team described both in its August 13, 2026 article.

In test monitoring, Claude provides readouts multiple times a day during a launch or experiment. In one experiment it noticed that the settings had changed partway through, which helped the team catch and fix the issue early.

In triage, a loop tracks the data questions channel. For each new question Claude chooses among three options: answer directly, start a deeper investigation, or bring in a human. The team says most of the work is already done by the time someone from the data team checks.